**How can I see which workspaces one of our service accounts belongs to?**

The Claude API has an endpoint for this, List Workspaces For Service Account, which is part of the beta organization API. Send `GET /v1/organizations/service_accounts/{service_account_id}/workspaces` with the account's ID in the path, and the response lists the workspaces that the service account is a member of. Each entry also carries the account's `workspace_role` in that workspace. The call needs an OAuth access token with the `org:admin` scope, because Admin API keys are not accepted on this endpoint. Memberships come back only while the service account is active.